Who is calling whom decides which credential applies when Claude Managed Agents runs on your own infrastructure. An application, the `ant` CLI, or the admin CLI sending a request to your server presents the server API key. A worker asking the server for work from its environment's queue presents the environment key. The server itself, reaching out to the inference provider for a model call, presents the inference credential. Together these make up the full set of three credentials in self-hosted Claude Managed Agents.